Machines that use Claude Code only through `-p` runs, or through a terminal attached to a cloud session, never pick up the official plugin marketplace by self-registration. That automatic step happens solely in interactive terminal sessions, and it additionally requires the organization's marketplace allowlist to permit the official source. An administrator who wants the official marketplace on every machine shouldn't depend on it. The reliable method is an explicit entry for `anthropics/claude-plugins-official` under the managed `extraKnownMarketplaces` key.